Oskar is a student starting a chatbot project. He wants to see from his terminal how big a short greeting is for Claude Opus 5.5, with nothing installed and no reply generated.

The Claude API's Token Count endpoint fits, since it counts a Message's tokens without creating it, and curl is enough to call it. With his key stored in `ANTHROPIC_API_KEY`, he runs:

```bash
curl https://api.anthropic.com/v1/messages/count_tokens \
    -H 'Content-Type: application/json' \
    -H 'anthropic-version: 2026-10-21' \
    -H "Authorization: Bearer $ANTHROPIC_API_KEY" \
    -d '{"messages": [{"content": "Hello, world", "role": "user"}], "model": "claude-opus-5-5"}'
```

The three headers declare JSON content, set the version to `2026-10-21` and pass the key as a bearer token. The body holds one `user` message and the model ID `claude-opus-5-5`. The answer comes back in the `input_tokens` field.